**Rollout checklist: what your Inference hooks server stores, and when**

Before a Claude Enterprise organization relies on its AI security server (the HTTPS service that returns allow or deny verdicts for Inference hooks, which only such organizations can use), walk through these storage checks.

**☐ Verdict records use `webhook-id` as their key.** Recording verdicts is your choice, but if you do it, build the key from this header. The body's `request_id` holds an identical value, so code that sees only the parsed body can read it there. A key generated on arrival would give a connection-failure retry a second record, while `webhook-id` stays the same on that retry.

**☐ Denials in the Activity Feed match your records.** Trigger a denial and find the `inference_hooks_request_denied` compliance activity for it. Each denial produces one, and it carries the `reference_id` that your server returned. Confirm that this value locates the corresponding record in your system. Expect a gap if the circuit breaker trips after sustained webhook failures: no per-request Inference hooks activities are recorded during that window, and a single `inference_hooks_circuit_breaker_tripped` activity marks the trip.

**☐ An archive-only server answers before it writes.** If the server exists to capture transcripts and always returns `{"action": "allow"}`, the verdict does not depend on the write. Send the verdict, then persist the frame, and the round trip stays off the user's critical path. The verdict timeout, 5,000ms by default and adjustable from 1 to 10,000ms, spans connection, TLS handshake, request and response, so a write placed ahead of the reply spends that budget.

**☐ The server has been load-tested.** Do this before rolling out to a large organization.